**Q: Reading through the Small Business plugin, I get the impression `call-list` has no scoring logic of its own and delegates all of it. Correct?**

A: Correct. In Anthropic's Small Business plugin, the `call-list` skill tells Claude to run the `lead-triage` workflow for the pull and the scoring, and its instruction is explicit: "Do not rebuild any of that here." The `lead-triage` skill owns five pieces: the HubSpot field list, the four-dimension scoring model, the note-body urgency fetch, the flat-score guard, and the enrichment leg, which adds company fit through Apollo or Clay for leads with no company on file. What `call-list` contributes at this stage is email context. For each lead that survives triage, it pulls the last 3 emails per contact from Mail and uses them to build talking points.